**Q: I figured a Claude Code mod had no file calls for deleting, moving or copying, and could only write text. Do I have that right?**

Not since Claude Code 2.1.333, released on November 30, 2026. It added these file operations for mods:

- `$.fs.remove` to remove
- `$.fs.rename` to rename
- `$.fs.copy` to copy
- byte writes on `$.fs.write`

A mod can therefore write bytes with the same `$.fs.write` call, and it has dedicated calls for the other three jobs. The release also extended `$.process` for mods with two options, `terminal` and `sandbox`. Run `claude --version` to confirm that you have 2.1.333 or later before relying on them.